Intuition Pump #4, "Static vs. Dynamic Understanding", in the scientific-problem-selection skill of Anthropic's Bio-Research plugin, is a prompt that pushes scientists from biological parts lists toward dynamic processes. It comes with three example projects. One is understanding growth factor signaling as well as we understand turning a key in a car engine. Another is building time-resolved cell atlases with lineage tracing through entire development. The third is following metabolite flux through pathways in real time.